**I do competitor research for a small agency and keep seeing Markifact's "Ad Library MCP" mentioned. What does it actually pull, and from which platforms?**

According to Markifact's listing for the Ad Library by Markifact plugin in the Claude marketplace, the Ad Library MCP, the tooling behind that plugin, does three things. It finds competitors' ads on five platforms: Facebook, Instagram, Google, TikTok and LinkedIn. It pulls each ad's copy, creatives and dates. Finally, it compares the competitors' messaging and offers. For an agency, that means asking Claude to gather a rival's ads across those platforms and then set their wording and promotions side by side. These capabilities are Markifact's own description of its product.